**Is there a flag for enabling C2PA signing on code execution output? And will it alter how my images look?**

No flag is needed. On the Claude API, supported image, video, and audio files that Claude produces in the code execution sandbox carry C2PA Content Credentials (a signed manifest in the file's metadata) when you download them through the Files API. Your requests and your response handling stay exactly as they are.

The visible content isn't touched, so a chart looks the same after signing. The bytes do change: the manifest adds a few kilobytes. As a result, the downloaded file has a different size and a different checksum from the copy inside the container. A test that compares a size or hash computed in the sandbox with the downloaded file will report a mismatch for signed formats.